**Okay, so ChatAndBuild says Japanese users need fewer tokens than English users. Why would that actually matter to anyone?**

Anthropic's ChatAndBuild case study argues that it gives non-English speakers a built-in economic advantage. ChatAndBuild, a no-code AI app platform using Claude, reported that users of dense languages like Japanese could state complex requirements in fewer tokens than English speakers. The case study reasons that better token utilization lets those users get more for the same cost in three ways: longer conversation histories, more complex context, and richer training for the AI agents they build. It presents this as a consequence of the linguistic efficiency that ChatAndBuild observed.